To learn what set off a given turn, whether a person typing, another agent or a background delivery, an application on the TypeScript Agent SDK reads `origin` on that turn's `SDKResultMessage`. Claude Code assigns the value found there. User-role messages have the same field on `SDKUserMessage`, where it states where the message came from. The field's type is `SDKMessageOrigin`, a union distinguished by `kind`, and the possible kinds are `human`, `channel`, `peer`, `task-notification`, `coordinator`, `auto-continuation` and `unclassified`.